**Where a system message with content may sit**

Whenever a door sensor fires, a smart-home controller inserts a notice into Claude's conversation immediately. If that moment falls just after Claude's text reply, the next request is rejected with a 400.

The Claude Messages API restricts the position of a mid-conversation system message that carries content, meaning `text`, `tool_addition` or `tool_removal` blocks. It must directly follow a `user` turn, which includes one carrying `tool_result` blocks, or an `assistant` turn that ends in a server tool result. After it, `messages` must end or an `assistant` turn must come next. Every other position returns 400, including the gap between an assistant's `tool_use` block and its answering `tool_result`.

The controller should queue each notice until the next `user` turn arrives:

```json
[
  { "role": "user", "content": "Set the house to night mode." },
  { "role": "assistant", "content": "Night mode is on." },
  { "role": "user", "content": "Turn down the heating too." },
  { "role": "system", "content": "The garage door is now open." }
]
```